**Laying out a streaming response view. Reasoning above the answer or below it? What order does Anthropic's sample use?**

Anthropic's "Streaming thinking summaries" example for Claude Platform puts the reasoning first. It shows the summary of Claude's thinking as that summary arrives, and Claude's answer follows. Thinking is the work that Claude does before it answers, and the text in a thinking block is a summary of that work.

Your layout should also handle responses with nothing to show ahead of the answer. With adaptive thinking, Claude determines for each request whether to think, so some turns have no thinking. With the `display` value `"omitted"`, the Claude API sends no thinking text ahead of a streamed answer, which lets the answer start sooner. Hiding the text saves no money, because you pay for the full thinking with any `display` value.